The AWS KMS key policy for Claude customer-managed encryption keys (CMEK) can be adapted to a few situations. Listing the compartment IDs of specific workspaces limits the key to those workspaces. A key that already exists in AWS KMS can be used for CMEK by replacing its key policy. When the policy being replaced belongs to a key that already protects Claude data, one more statement has to be added.